**Q: What do the first and follow-up requests look like with message threads on the Claude API?**

Message threads keep a conversation on the server so you can stop resending it. The first call sends everything as usual and creates the thread. Each later call sends only its new messages together with the ID of the previous response, and leaves out the system prompt, tools, and earlier turns. These are the thread-related request fields in Python, where `previous` is the last response you received:

```python
first = {"system": system, "messages": history, "thread": {"type": "create"}}

later = {"messages": [new_message], "thread": {"type": "continue", "previous_message_id": previous.id}}
```

The first call still uploads the full conversation. A thread doesn't cache the prompt, so keep `cache_control` on every request if you also want prompt caching.